The number that an Anthropic workspace has for a given limiter type comes from one of two places. An override stored at workspace level supplies it if `source.type` is `workspace`, and the organization's figure supplies it otherwise. Either way, Terraform reports the number in `value`, an attribute of each `items.limits` element in the `anthropic_workspace_rate_limits` data source.